A freelancer building an order tracker for Claude conversations wants some panels to look slightly lifted off the page. He has been copying shadow snippets from his older web projects, and none of them match one another.

Because the tracker is an MCP App, an interactive interface that appears in Claude's conversational flow, it automatically receives style variables from the host client. Four of them are shadow tokens, CSS custom properties that provide drop-shadow values: `shadow-hairline`, `shadow-sm`, `shadow-md` and `shadow-lg`. He can throw out the borrowed snippets and choose among these four. In CSS, each is written with `var()` and a leading double dash, such as `var(--shadow-sm)` or `var(--shadow-lg)`. Drawing his shadows from the host's tokens, as with its colors and radii, helps the tracker feel native to Claude.